Henrik administers Claude for an engineering firm on an Enterprise plan. He has restricted tools through custom roles and assumes this covers everything. Then he learns that one engineer runs a connector on her own laptop, and that another department uses Claude Cowork deployed on a third-party platform.

Connector permissions in custom roles have a defined scope. They govern the connectors that the organization has added under Organization settings > Connectors, for members whose role is set to "Custom." Two cases fall outside it:

- Connectors that a member runs locally on their own machine.
- Claude Cowork when it is deployed on a third-party platform.

Nothing Henrik sets on the Connectors tab of the role editor reaches the engineer's local connector or that department's deployment. For the third-party Cowork deployment, he should use MDM instead of role settings.